Linking a claude.ai account to Claude Tag in Slack can stall on an access error, and the remedy depends on which account the browser is using. The error page shows it after **Signed in as**. A non-work address calls for **Sign in with a different account** and a sign-in with the work account. A correct work address calls for a membership check by the Claude admin, the person who manages the organization's Claude account at claude.ai. Either way, finish by selecting **Connect Claude account** in Slack again. These steps address the page titled **Can't access this organization**.